**Q: I opened a skill in a Cowork plugin and saw `~~chat` and `~~project tracker` in the text. My guess is that those stand in for whichever tools a team actually uses. Is that it?**

That's it. Anthropic's create-cowork-plugin skill has plugin files such as skills and agents reference tools generically with `~~category` placeholders, each standing for whatever tool the user connects in that category. For example, `~~project tracker` might mean Asana, Linear, Jira or any other project tracker with an MCP server. During customization with the cowork-plugin-customizer skill, the placeholders are replaced with specific tool names. Before that step, a plugin file reads like this:

```markdown
Check ~~project tracker for open tickets assigned to the user.
Post a summary to ~~chat in the team channel.
```